Voyado Customer Engagement is a plugin listed in the Claude marketplace. Its listing sums up its purpose in one line: "Access, analyze and build with your Voyado Customer Engagement data." The three verbs in that line cover getting at the data, examining it, and producing something from it. The listing page on claude.com carries an "Add to Claude" link for the plugin.